**An unanswered confirmation request versus the container's life**

An unanswered confirmation request, the prompt to approve a held tool call, stays open with no time limit in Claude Managed Agents on Amazon Bedrock (beta). The session keeps waiting until your client responds or interrupts it. The sandbox doesn't share that patience in every case. On Amazon Bedrock AgentCore Runtime, which gives each session its own container, a long wait can last beyond that container, and the files inside it don't survive either.